Kofi, a freelance contractor, has inherited a Linux kiosk app that uses Zoom for video. The code talks about meetings in some places and sessions in others, and he cannot tell which Zoom product it was built on.

The first check in the Video SDK Linux preflight runbook settles this question. The runbook ships in the Zoom plugin in Anthropic's knowledge-work-plugins repository, and it calls the step "Confirm Integration Surface." It asks for three things:

- Confirm that the integration is a Video SDK custom session flow for Linux, not Meeting SDK.
- Verify that the UI and state are driven by session events, not meeting semantics.
- On wrapper platforms, check the synchronization of the JS/native bridge.

Kofi therefore identifies the SDK first, then looks for interface logic that assumes meeting behavior. The bridge check applies to him if the kiosk app runs on a wrapper platform.